**`Box-macOS` and `Box-Windows` entries in the Enterprise Admin Console**

`Box-macOS` and `Box-Windows` are the names given to two separate managed MCP server entries for Box when a Claude Desktop fleet on third-party inference includes both operating systems. Two entries are necessary because an entry holds only one path for the client secret helper script, the on-device script that prints the Box OAuth secret. Each entry points to the script's location on its own operating system.